An OAuth authorization server built to verify workload authorization grants, the beta agent-identity JWTs from Claude Managed Agents, will reject tokens that arrive from Claude Tag. The cause is a format difference: the grant verification checks cover Managed Agents only, and Claude Tag's tokens are built differently. Teams that want to accept them follow Claude Tag's own "Connect an authorization server" setup.